**Q: We have an outbound network allowlist, so a hijacked coding agent can't get data out. Correct?**

Not entirely. Egress allowlisting at the network layer, which limits outbound traffic to approved destinations, is how organizations handle data exfiltration today. Anthropic's enterprise guide to securing coding agents (November 23, 2026) warns that a compromised agent can send data out through services you already allow. It also differs from traditional malware: the agent can try multiple routes that the attacker doesn't have to define in advance. The guide still counts egress allowlisting as part of a good answer on bounding an incident's blast radius, alongside kernel-level sandboxing or an isolated VM for each session.